Jamal, a first-year special education teacher, has watched plenty of videos about AI in the classroom. None of them checked what he had understood, and none left him with any marker of having finished. He has been keeping a handwritten list of what he watched, and for his next round of learning he wants something with a test and a sign of completion built in.

"AI Fluency for pK–12 Educators," a 10-lesson course on Claude Academy, includes both a course quiz and a completion badge. In the course outline, the "Course Quiz" entry appears after the last lesson, "Closure and enrichment," and the "Completion badge" entry is listed after the quiz. Jamal can open the course on Claude Academy, work through the lessons up to "Closure and enrichment," and then take the Course Quiz.